**I'm already logged in to GitHub with the `gh` tool on my laptop. Can Claude Code reuse that for cloud sessions?**

It can. Run `/web-setup` inside Claude Code, and it connects your GitHub account for cloud sessions by using the credentials of your local `gh` CLI, GitHub's command-line tool.

```
/web-setup
```

The name suggests general web settings, but the command's job is this GitHub connection. Because it draws on the local `gh` credentials, run it on the machine where you are signed in to `gh` with the GitHub account that you want your cloud sessions to use.